# What the Accounting Email Listener does

The email-agent demo in the anthropics/claude-agent-sdk-demos repository includes a Python script named the Accounting Email Listener. It is an automated listener for Gmail: it picks out messages that relate to accounting and tags them with a label called 'finance', so that financial mail is easy to organize. The script creates that label itself and then applies it to each matching email.

## Detection

Matching is keyword based. The financial terms that the listener looks for include invoice, receipt, payment, bill, expense, budget, tax, payroll, financial statement, reimbursement, purchase order and audit, among many others. These live in a Python list, `ACCOUNTING_KEYWORDS`, inside `accounting_email_listener.py`, and a user extends detection by adding entries there:

```python
ACCOUNTING_KEYWORDS = [
    'invoice', 'receipt', 'payment',
    'your_custom_keyword_here',
    # ...
]
```

## The label

The 'finance' label is green. Its appearance is defined in the `create_or_get_label()` method as a pair of hex colors, one for the background and one for the text:

```python
'color': {
    'backgroundColor': '#16a765',  # Change hex color
    'textColor': '#ffffff'
}
```

Editing the hex value gives the label a different color.

## Memory between checks

To avoid labeling the same message twice, the listener keeps a record of the IDs of emails it has already handled. That record is the file `processed_emails.json`, which the script creates. When tracking seems wrong, this file is the one to inspect.